**Q: Our agents run long and burn tokens. How did Dust structure its prompt caching to deal with the same problem?**

Dust, the AI agent platform, faced higher token consumption once its agents began running longer, and it worked with Anthropic's Applied AI team to optimize prompt caching as an offset. The result, described in Anthropic's case study, was a three-tier structure:

1. Globally shared instructions, cached for an hour.
2. Workspace context, cached on a shorter window.
3. Per-user context, also cached on a shorter window.

The content shared most widely therefore gets the longest cache duration. One hour is the only duration the case study specifies; the other two tiers are described only as shorter.